`read:compliance_activities` is a scope that a credential must carry to consume the Activity Feed, which Anthropic's Compliance API serves at `/v1/compliance/activities`. Two kinds of key can hold it for this purpose: a Compliance Access Key or an Admin API key. Whichever of the two an integration uses, the scope has to be present on that key.